The finance lead at a design agency noticed that one busy Slack channel was driving most of the Claude bill and asked an admin to cap it. The admin searched the Claude Tag admin settings and found nothing about money, because spending has its own page. For Claude Tag, the product that runs Claude in Slack channels, spend limits are on the usage page at `claude.ai/admin-settings/usage/claude-tag`, and an admin changes them there. The page holds the organization-wide limit, the default limit for channels, per-channel limits, and each channel's spend against its limit, so the admin sets a limit for the busy channel and watches its spend in the same place. Two exceptions apply. The page is not available to organizations that bill through a reseller, and usage covered by a promotional credit isn't counted there and shows as $0.00.